Checked-out code from different owners is kept apart in Claude Code self-hosted environments (a Team and Enterprise public beta) by a locking rule. The first session claimed determines the one owner being served, and concurrent sessions for that owner can then run side by side until the configured capacity is reached. The component that follows this rule is the runner, the program on your hosts that executes cloud sessions.